Priority Tier commitments, part of the Claude API's legacy service tiers feature, are each defined by four terms. The first two are throughput figures, one counted in input tokens per minute and the other in output tokens per minute. The third is the duration of the commitment, and the fourth is the specific model version it covers. Priority Tier is the service tier whose requests the API serves ahead of all others. Anthropic has stopped selling these commitments, so the four terms describe agreements that organizations already hold and can use through their contract end date.